**Q: I assumed `client.Beta.Organization.Connectors` in the Anthropic Go SDK would have the usual New, Update and Delete. Am I missing them?**

You aren't missing anything, because they don't exist there. This beta resource in anthropic-sdk-go has two methods, and both only read. `Get` fetches one connector through GET /v1/organizations/connectors/{connector_id} and returns `*anthropic.BetaConnector`. `List` calls GET /v1/organizations/connectors and returns `*pagination.PageCursor[anthropic.BetaConnector]`.

```go
var getParams anthropic.BetaOrganizationConnectorGetParams
connector, err := client.Beta.Organization.Connectors.Get(ctx, connectorID, getParams)

var listParams anthropic.BetaOrganizationConnectorListParams
page, err := client.Beta.Organization.Connectors.List(ctx, listParams)
```

Each call takes a `context.Context` first and also returns an `error`. The `connectorID` string is needed only for `Get`, where it fills the `connector_id` path parameter.